**Do I have to send a `nonce` when people sign in with Claude? If so, is there a size cap?**

It is recommended rather than required. In an authorization request for signing in with Claude (beta), `nonce` is a random value that your app supplies, and it can be as long as 512 characters. The server at `auth.claude.com` echoes that value back inside the ID token, the token that identifies the person who signed in.

Sending one comes with a follow-up job: any app that includes a `nonce` should check it. Keep the value you generated for the request, and when the ID token arrives, compare the returned nonce with the one you sent.